# Test plan: a failure classifier for the Claude Python SDK

The function under test runs a caller-supplied function that uses the `anthropic` package and returns a label for the outcome.

```python
import anthropic

def classify(call):
    try:
        call()
        return "ok"
    except anthropic.EnforcedSpendLimitReachedError:
        return "spend_cap"
    except anthropic.RateLimitError:
        return "other_429"
    except anthropic.GatewayTimeoutError:
        return "gateway_timeout"
    except anthropic.OverloadedError:
        return "overloaded"
    except anthropic.InternalServerError:
        return "server"
    except anthropic.APIStatusError as e:
        return "billing" if e.status_code == 402 else "other"
```

**Case 1: clause order.** Simulate a Messages API 429 with the code `enforced_spend_limit_reached` and expect `spend_cap`. Each class catches its subclasses too, so swapping the first two clauses lets `RateLimitError` take the error and the test fails.

**Case 2: server errors.** A 504 raises `GatewayTimeoutError` and a 529 raises `OverloadedError`. Since `InternalServerError` matches any 5xx, those two included, it sits below them. Expect `server` for a 500.

**Case 3: a status without its own class.** No class is dedicated to 402. It reaches `APIStatusError`, where `status_code` identifies it. Expect `billing`.

**Case 4: named 4xx classes.** These have no clause here, so each should yield `other`, because `APIStatusError` covers every error response.

| Simulated status | Class raised |
| --- | --- |
| 400 | `BadRequestError` |
| 401 | `AuthenticationError` |
| 403 | `PermissionDeniedError` |
| 404 | `NotFoundError` |
| 409 | `ConflictError` |
| 413 | `ContentTooLargeError` |
| 422 | `UnprocessableEntityError` |

**Case 5: an error event in a stream.** Python code catches such an event as `APIStatusError`, the same class that covers error responses. Assert that it does not escape `classify`.